The synthesize-research skill of Anthropic's product-management plugin states that personas "should emerge from research data, not imagination," and it builds them in four steps. First, identify behavioral patterns: clusters of similar behaviors, goals and contexts across participants. Second, define the distinguishing variables that separate one cluster from another, such as company size, technical skill, usage frequency or primary use case. Third, create a persona profile for each behavioral cluster. Fourth, validate with data by checking whether each persona segment can be sized using quantitative data.